**Briefing: combining and evolving agent workflow patterns**

Anthropic's article "Common workflow patterns for AI agents—and when to use them," dated March 5, 2026, covers three patterns. A sequential workflow executes tasks in a fixed order. A parallel workflow runs independent tasks across several agents at once. An evaluator-optimizer workflow has one agent generate output and another critique it in a loop.

**Nesting.** Choosing one pattern does not exclude the others, and Anthropic says they can be nested as complexity demands. A sequential workflow might contain parallel processing at certain stages, where multiple independent operations happen before the next step begins. An evaluator-optimizer workflow might run its evaluation in parallel, with several evaluators each assessing a different quality dimension at the same time.

**Upgrade paths.** According to Anthropic, the three patterns offer clear upgrade paths as requirements change. When a stage of a sequential workflow becomes a bottleneck, parallel processing can be incorporated there. When quality standards tighten, an agentic approach can add evaluation. The patterns are modular, so these changes don't require complete rewrites.

**Preparation for parallel agents.** Parallel agents produce separate results that have to be merged, and the rule for merging them is the aggregation strategy. Anthropic advises designing it before implementing the parallel agents. The options it raises are taking the majority vote, averaging confidence scores, or deferring to the most specialized agent. A clear plan for synthesizing results prevents a team from collecting conflicting outputs with no way to resolve them.